**Canonical leaf JSON: form and content**

Canonical JSON is the body of each leaf (event entry) in the Access Transparency transparency log, a beta part of the Claude Compliance API. Its form is strict: object keys are sorted, insignificant whitespace is absent, strings use minimal escaping, and no number occurs anywhere. Its content is limited to the fields of the leaf's version, so served extras such as `workspace_uuid` and `transparency_log_leaf_index` are left out. Each string, `reason_code` and both timestamps included, repeats the Activity Feed's bytes without alteration.